A museum is building a kiosk guide. Visitors point a camera at an exhibit label, ask a question in their own language, and expect the guide to look up today's tour times. The developer has sketched three separate services for this: one to read pictures, one to translate, and one to call the schedule system.

A single Claude model covers those jobs. Claude is Anthropic's family of large language models, and every current model takes text and images as input, works across languages, and supports tool use, meaning that it can call functions such as the schedule lookup. Its output is text.

The latest lineup has four members: Claude Fable 5.2, Claude Opus 5.6, Claude Sonnet 5.6 and Claude Haiku 5.5. Because all four share these capabilities, the museum can choose among them on other grounds, such as speed and price.